**Briefing: the What If the Tactician Built This plugin**

What If the Tactician Built This is a plugin in the Claude marketplace on claude.com. Its maker is Lex from SigmaStudioz, and the listing shows the developer tier Verified. Verified plugins come from developers whose identity Anthropic has verified.

**Contents.** The plugin includes a single skill, and the skill carries the plugin's name in hyphenated form: `what-if-the-tactician-built-this`. Its description says to use it for negotiation strategy when two conditions hold. A counterparty, meaning the party on the other side of the negotiation, is able to respond, and a deadline constrains the next move.

**Claimed method.** The marketplace listing describes two kinds of work. The first is forward play: the plugin takes each real option and follows it to its end state, and that projection includes how the other side will answer. An option is therefore traced past the user's own move and through the reply that it draws.

The second is a review given on request. When a user asks to have the Tactician take a look, the listing says, the plugin returns a plain-verdict review. That review picks out "the one narrow path that still wins" and names the deliberate sacrifice that goes with it, so the recommended path is stated together with what is given up on purpose to take it.

Both descriptions are the listing's own account of what the plugin does.